A spreadsheet cell that begins with `=`, `+`, `-`, `@`, a tab or a line break can be read as a formula or can break the row structure. Text from a counterparty (contract quotes, party names, registered agent data, CLM exports) may start that way, and it is regarded as attacker-controlled. Claude is therefore required to neutralize such text before any cell is written to Excel, Sheets or CSV. The rule is the formula injection defense of the integration-management skill in Anthropic's corporate-legal plugin.